Looking at the files attached to a recorded Zoom lecture, a university web developer sees several text-like entries. He needs captions for the video player and the complete text for a searchable archive, and he is unsure which entry is which.

The Zoom plugin's AI Companion Integration guide, in Anthropic's `knowledge-work-plugins` repository, lists three transcript-related file types in Zoom's Cloud Recording API. `TRANSCRIPT` is the full meeting transcript and comes with a VTT or JSON extension. `CC` holds closed captions and comes as VTT. `SUMMARY` is the AI-generated summary and comes as JSON.

These values appear in the `file_type` field of each entry in `recording_files`, returned by `GET /v2/meetings/{meetingId}/recordings`. He takes the `CC` file for the player and the `TRANSCRIPT` file for the archive, checking `file_extension` on the latter because it may be either format.